How does Terraform know which company's Claude settings it is supposed to manage? A developer at a veterinary scheduling service asks this after drafting a block for the clinic-support channel in Slack. The block contains Slack's IDs, yet nothing in the project identifies the company's own Anthropic organization.

That identification belongs in the provider block. To manage Claude Tag, which covers Claude's behavior in Slack, the developer installs Anthropic's Terraform provider and sets `organization_id` in the provider block to the ID of the Claude Enterprise organization. The value is the Anthropic organization's ID, separate from the Slack workspace ID.

The credential goes elsewhere: the provider reads an Enterprise Admin API key from `ANTHROPIC_API_KEY`, with the `read:claude_tag` scope, plus `write:claude_tag` to apply changes. The Claude Tag API behind these resources is a beta for Claude Enterprise organizations only.